Quality reviewers at a bike-rental company's support desk read back what the help agent said to riders, both after the fact and while a chat is still running. Their tool must only look, never change anything. On Claude Platform on AWS, each API route maps to an IAM action under the `aws-external-anthropic` prefix. Every read beneath a Claude Managed Agents session falls under one action, `GetSession`:

```text
GET /v1/sessions/{id}/events
GET /v1/sessions/{id}/events/stream
GET /v1/sessions/{id}/resources
GET /v1/sessions/{id}/resources/{id}
GET /v1/sessions/{id}/threads
GET /v1/sessions/{id}/threads/{id}
GET /v1/sessions/{id}/threads/{id}/events
GET /v1/sessions/{id}/threads/{id}/stream
```

Granting `aws-external-anthropic:GetSession` to the review tool's role therefore covers finished history, live streams, resources and threads together. Events and threads have no separate read action. AWS CloudTrail records each of these calls as a Data event, so that is the event type under which the reviewers' reads appear.